A tester for a call-center software firm suspects that the Windows client sometimes fails to hear about the first audio events after a user joins a Zoom video session. She asks the developer what could cause it.

One candidate appears in the Zoom plugin's guide to the Zoom Video SDK on Windows. According to the guide, setting `audioOption.connect = true` during session join may cause audio to connect before the session is fully established, potentially missing early audio callbacks, the notifications the SDK sends to the app's delegate. The guide words this as a possibility, not a certainty. Its remedy is to set `sessionContext.audioOption.connect = false` before joining and call `startAudio()` on the audio helper inside `onSessionJoin`, once the session has been joined.